A property-management app has two kinds of work. Daily, a tenant's request goes to a plumbing or electrical specialist. Yearly, inspection notes for every building need reviewing quickly. The developer assumes one team setup must cover both.

Claude Managed Agents (beta) offers a mechanism for each. A roster, `subagents.predefined_agents`, suits the daily requests: the agent hands well-scoped tasks to cheaper workers or to specialists with their own system prompts and tools. Dynamic workflows, `"workflows": {"type": "enabled"}`, suit the yearly review. The agent writes a program that runs many agents in phases, which fits work with many pieces, parallel work, or a long task that should finish sooner.

Both live in one `multiagent` block of type `multiagent_20261001`. A run ignores the roster, so specialists it should use are also listed in `workflows.predefined_agents`. Amazon Bedrock takes only the `coordinator` type, which can't start runs.